Halfway through a week of work on a weather dashboard, Olu notices that he keeps asking for clearer names than `x` and `tmp`. He has said so in several conversations and would like the preference written down somewhere that lasts.

In Claude Code, the place for it is CLAUDE.md, the file of project details that is automatically included as context in all future conversations. Olu can add a note at any time after the file exists, in two ways. The first is to ask Claude to put it there:

```
Add "Always use descriptive variable names" to CLAUDE.md
```

The second is to run this command, which opens his CLAUDE.md files so that he can edit them himself:

```
/memory
```

Asking Claude suits a quick one-line rule, while `/memory` lets Olu word the note or rearrange existing ones by hand.